In an editing tool for a small publisher, authors drop quoted passages into the middle of their own sentences, and the developer wants Claude to know which words were typed and which were copied in. Moving the passages to the end would break the sentence. The `inline_pastes` field of `SDKUserMessage`, in TypeScript Agent SDK v0.3.280 or later, marks pasted parts that already sit inside `message.content`, one string per paste.

```typescript
const message: SDKUserMessage = {
  type: "user",
  message: { role: "user", content: `Tighten this: ${passage} Keep the tone.` },
  inline_pastes: [passage],
  parent_tool_use_id: null,
};
```

Claude Code may wrap each listed paste in `<pasted_content>` tags where it stands. It uses only the first 100 entries that aren't blank and ignores the rest. When `message.content` has several text blocks, it wraps only pastes that are in the last text block or that fill a whole block.